**I was told keep-tail compaction always means sacrificing the recent turns' reasoning. Still true on the Claude API?**

Not in every case. On models with preserved thinking, where `thinking` blocks are validated against the history that produced them, a purely client-side scheme that keeps a verbatim tail has to strip thinking from that tail. The beta `compact-2026-09-04`, on-demand compaction, offers an append-only form (one that leaves everything already sent unchanged) for both keep-tail and background compaction.

Its availability depends on the model and the platform, so check yours before relying on it, and measure it as one more scheme alongside your current one. Kept thinking also stays valid only if each compaction request since it was produced ran on a model with preserved thinking.